For a coding bootcamp, an instructor is preparing a starter project in which students send a document to Anthropic once and then ask Claude many questions about it. Students will adapt the template to all kinds of products later, so she wants a slide on where the technique stops being suitable.

The template uses the Claude Files API: an upload returns a `file_id`, and Messages API requests refer to that ID instead of resending the content.

Her slide states one limit. If an application's data has to be handled under HIPAA, or under zero data retention (ZDR), the Files API can't be relied on to provide that. Its endpoint, `/v1/files`, is not eligible for HIPAA and not eligible for ZDR. She adds the retention rule beneath: uploaded files remain stored until they are explicitly deleted or reach their configured expiration.